**Q: I want an inventory of every channel in our Slack workspace. The Claude Tag list endpoint gives me that, right?**

No. The List Slack Channels endpoint in the Claude API beta, GET `/v1/organizations/claude_tag/slack_channels`, returns only the channels that are set up for Claude Tag. It covers one Slack workspace and orders the results newest first by `created_at`. A channel that has not been set up does not appear at all. Slack holds the full list of a workspace's channels, so a complete inventory has to come from Slack, and this endpoint tells you which of those channels are set up.